**Can't I just send Claude a post and ask "is this OK?" Surely it already knows what counts as bad content.**

That question leaves out your rules. Moderation works only when Claude correctly interprets the requirements of your particular application, so the first step is a prompt that spells them out. The Python examples in Anthropic's content moderation guide put the content inside `<message>` tags and list the unsafe categories, one per line, inside `<categories>` tags:

```python
unsafe_category_str = "\n".join(unsafe_categories)

assessment_prompt = f"""
Determine whether the following message warrants moderation,
based on the unsafe categories outlined below.

Message:
<message>{message}</message>

Unsafe Categories:
<categories>
{unsafe_category_str}
</categories>
"""
```

The full prompt then adds the JSON response format. You can customize the category list, for example by adding "Underage Posting" to keep minors from creating content on your site.